When a Claude Code command is unavailable because its built-in plugin is off or not running, the message identifies that plugin by the name shown in `/plugin`. Claude Code 2.1.333 introduced this wording on November 30, 2026, and in the same release made a running built-in plugin a requirement for example prompts, the tab title's mark, the shipped spinner tips and words, `/radio` and `/stickers`. `spinnerVerbs` and `spinnerTipsOverride` tips keep showing regardless.